Raising the thinking budget while leaving the token limit alone can break a working Claude API request. Here the extended thinking budget has outgrown `max_tokens`:

```json
{
  "max_tokens": 4000,
  "thinking": {"type": "enabled", "budget_tokens": 6000}
}
```

The developer has two repairs: increase `max_tokens` above 6,000, or cut `budget_tokens` below 4,000. Until one is made, and provided interleaved thinking isn't in effect, the API answers with a 400 `invalid_request_error` beginning "`max_tokens` must be greater than `thinking.budget_tokens`". Extended thinking is a deprecated setting for earlier Claude models, and interleaving refers to thinking after tool results.